Before a board meeting, the operations director of a payments startup gathers the blockchain queries his analyst wrote last month. They already exist in Allium Explorer, but the board wants a single report page with the charts side by side.

The Allium plugin for Claude provides an agent named dashboard-builder for this. Allium's Claude marketplace listing says to use it to create or update an Allium Explorer dashboard from queries that already exist, and to trigger it whenever the user asks for a dashboard, a report page, or a set of charts laid out together. The director's request meets both points: the queries are written, and he wants them presented as one page. If the board asks for changes afterward, the same agent can update the dashboard.